# Troubleshooting Claude Tag in an IT help channel

Claude Tag is Claude added to a channel as @Claude. In an IT help channel it answers requests from the knowledge base and passes the rest to the owner, the person who decides on them.

**Claude does not answer posts that leave out @Claude.**
Check the channel's Respond automatically setting, which decides whether Claude answers messages that do not tag it. Anyone in the channel can turn the setting off by asking Claude, so another member may have done so. While it is off, Claude is mention-only and requesters include @Claude in their posts.

**A request needs the owner, but no ticket appears.**
Check how the ticketing tool is connected. Filing depends on the tool being connected to this channel with write access. With that connection, Claude files the request under its own name and assigns it to the owner, so look for Claude's name on the ticket.

**The channel's history never names the owner or the location of the policies.**
The job is assigned in a single message sent once in the channel. From then on, Claude answers each new request in its thread, asks for missing details and passes on what it cannot resolve. When the history does not show the owner or where the policies are kept, that message should state both.

**Claude routed a request the wrong way.**
It may have answered something that belonged to the owner, or sent the owner something it could have answered. The owner says so in that same thread and asks Claude to update its memory for the channel. Later requests get the corrected treatment.